A founder sketching a developer-tools startup is tempted to build one product that covers everything a programmer does. Before committing, he looks at how an established company in the field frames the choice.

Cognition, which builds the AI software engineer Devin, took the opposite view. Its CEO, Scott Wu, told Anthropic in a Q&A: "I really don't believe that there's just a single product for all of code or all of software engineering." He described two questions Cognition has always asked: what one thing it wants to narrow in on and focus on above all else, and how to make that thing "a true best-in-the-world experience."

If the founder followed Wu's reasoning, he would pick a single part of software engineering, put it ahead of the rest, and aim to be the best anywhere at it.